NumbersGame Ramp, the Claude plugin that lets accounting firms read clients' Ramp businesses, includes a problem sweep that answers "What looks wrong?" The sweep checks a client's Ramp data for possible duplicates, personal spend, unusual amounts, missing receipts or memos, overdue bills, unapplied vendor credits and stuck reimbursements. Because the plugin is read-only, the sweep reports these items and changes nothing in Ramp.